**Our team refers to TestDino manual runs by labels like RUN-12. I assume the tools take that label directly and I don't have to look up some internal identifier. Correct?**

Correct. In TestDino's manual-run tools, the `runId` parameter, which identifies a manual execution run, accepts either of two forms: an internal ID or a counter-style ID such as `RUN-12`. The testdino-manual-runs skill in the TestDino plugin lists this among its important details.

That means a request like "show all test cases in run RUN-12" already carries a valid `runId`. If you do hold the internal ID for a run, that value is accepted in the same parameter.